Claude Fable and Claude Mythos models on Microsoft Foundry are hosted on Anthropic only, as are several Opus and Sonnet models. None of the following has an Azure-hosted version:

- Claude Fable 5.2, 5.1, 5: `claude-fable-5-2`, `claude-fable-5-1`, `claude-fable-5`
- Claude Mythos 5.2, 5.1, 5 (limited availability): `claude-mythos-5-2`, `claude-mythos-5-1`, `claude-mythos-5`
- Claude Opus 5.6, 4.7, 4.6: `claude-opus-5-6`, `claude-opus-4-7`, `claude-opus-4-6`
- Claude Opus 4.5 (deprecated): `claude-opus-4-5`
- Claude Sonnet 4.6: `claude-sonnet-4-6`

Separately, Claude Mythos Preview is a research preview that invited customers can access on Foundry.